**Q: My MCP client negotiated an extension with a server, and now extra fields arrive in messages. Both sides agreed to the extension, so can I take that data at face value?**

You shouldn't. Under SEP-2133 (created 2025-01-21), Model Context Protocol clients and servers SHOULD treat any new fields or data introduced as part of an extension as untrusted, and they SHOULD comprehensively validate them. An extension is an optional addition beyond the core protocol, and the recommendation covers any field or data that it introduces. It also runs in both directions: your client validates the extension data that it receives, and a server does the same on its side.

SEP-2133 is Final and serves as a historical record, so check the current MCP specification and changelog for authoritative requirements.